Whether to retry after the Claude Compliance API returns the 404 `Remote session not found.` depends on the cloud session's listing. A session absent from the list was deleted, and its transcript cannot be fetched. One that shows `status` `pending` should be requested again once the status changes. Both the ID and the status can be checked with `GET /v1/compliance/apps/sessions/remote`.